A business owner who hears only "cut it by 30%" cannot feel what that means, and may say yes, see the bill, and realize they agreed to an outcome they had not imagined. To prevent this, any executed change to an ad budget has to show the monthly cost in absolute dollars both before and after, with the percentage appearing only alongside those amounts. Claude receives this rule from the ad-manager skill in Anthropic's Small Business plugin.